`egressProxyUrl` and `egressProxyPacUrl` name the proxy that Claude Desktop uses, the second by way of a script. In v20.24353.0 (2027-01-05), the app's own Git traffic over HTTPS started going through that proxy, and sessions began using it even when the script answers slowly. Hosts the proxy can't carry belong in `NO_PROXY` in Claude Code's managed settings. If `NO_PROXY` is the first managed setting, follow the "Add a key to Claude Code managed settings" procedure, because a first managed setting can turn off other policies.